`examples/run1-webshop/` is a directory in Anthropic's On-Call Kit, the GitHub repository anthropics/oncall-kit. It contains a complete run of the kit for a fictional team outside CI, which is the domain the rest of the kit uses as its worked example. The run includes a filled-in policy file, and the README puts its total human time at about 2 hours.